A Legacy Zero Data Retention (ZDR) arrangement removes the option of using the Batch API in a workspace with Anthropic Human Review off. The restriction reaches workspaces that have moved to Enterprise Frontier Safeguards too. An affected organization can use the Messages API instead, or send batches from a workspace where Anthropic Human Review, Anthropic's review of automated safety findings, is on. Organizations without such an arrangement can use the Batch API with review off.